**`Duration.ofSeconds(30)` as a `timeout`: the streaming pitfall in the Anthropic Java SDK**

`Duration.ofSeconds(30)`, passed as a `timeout`, bounds the whole request in the Anthropic Java SDK, and streaming requests are not exempt. A Claude API stream that is still running when the 30 seconds are up is ended. This differs from `Timeout.builder().read(...)`, whose value concerns only the time a started stream spends with no data, 5 minutes by default. One measures total length and the other measures a gap.